Latency metrics in a Claude API application do not always move together. Someone optimizing total task time may also care about how soon the first text or tool call appears, and a change that finishes tasks sooner can make that first output slower. Such a trade needs a boundary on the metric that got worse. That metric is the second wait, and its default boundary is today's value: it should not get worse than it is now.